**Logging spend by group on a Claude apps gateway**

Administrators who want a Claude apps gateway to log spend by group can turn the feature on with a single setting, as long as they run v2.1.327 or later. The setting takes a short label, and `team` is one example. Put the label in `gateway.yaml`, inside the `admin` block, under the key `billing_group_tag`.

```yaml
admin:
  admin_groups: [platform-finops]
  billing_group_tag: team
```